Closing loopback on a Windows machine where it was opened for sandboxed commands requires a reinstall: run `windows-install` elevated, add `--force`, and omit `--allow-loopback`. No other route changes the mode, because the filters behind it need an administrator. `--force` is what any change to an existing install requires. Anthropic Sandbox Runtime (srt), in its alpha Windows support, fixes this loopback mode at install time for the entire machine.